The create request that restarts a Claude message thread after threshold compaction (beta) carries `system`, any `tools`, the edit with `pause_after_compaction` still `true`, and the same headers, `message-threads-2026-08-12` and `compact-2026-01-12`. Its first message is an `assistant` message containing only the `compaction` block; the response's other blocks and all earlier messages are left out.

```json
{
  "model": "claude-opus-5-6",
  "max_tokens": 16000,
  "system": "You are a support agent for Acme. Keep replies short.",
  "thread": { "type": "create" },
  "context_management": {
    "edits": [{ "type": "compact_20260112", "pause_after_compaction": true }]
  },
  "messages": [
    {
      "role": "assistant",
      "content": [{ "type": "compaction", "content": "[summary text]" }]
    }
  ]
}
```